**Four outcomes of a Claude message request in Rust**

Success, a rate limit, a timeout, or anything else: one `match` on the awaited `create` call covers these four outcomes in the Claude API Rust SDK. Success is `Ok(message)`. The rate-limit case is an API error whose `kind()` equals `ApiErrorKind::RateLimit`, found under `CallError::Api`. The timeout case is the `CallError::Timeout` variant. Everything left falls to a catch-all that returns the error.

```rust
use anthropic::{ApiErrorKind, CallError};

match client.messages().create(params).await {
    Ok(reply) => println!("{}", reply.text()),
    Err(CallError::Api(e)) if e.kind() == ApiErrorKind::RateLimit => eprintln!("Slow down: {e}"),
    Err(CallError::Timeout(e)) => eprintln!("No answer in time: {e}"),
    Err(e) => return Err(e.into()),
}
```